**Decision guide: identifying an unknown Compliance API key and its scopes**

You have inherited a key used with the Claude Compliance API and need to know what it can do. Three signals are available, and the right one depends on what you can access.

**If you have only the key string, read its prefix.**

| Prefix | Type | Where its scopes come from |
| --- | --- | --- |
| `sk-ant-admin01-` | Console Admin API key | The time at which it was created |
| `sk-ant-api01-` | Enterprise Admin API key | The selection made at creation |

An `sk-ant-api01-` key whose scopes are all Compliance API scopes also goes by the name Compliance Access Key. The prefix settles the type but does not list the scopes.

**If you can sign in to the settings, look the key up.** For a Compliance Access Key, go to **API** under **Organization settings** in claude.ai and open the **Keys** section, where the **Scopes** column shows what each key holds. Deletion happens in that section too. A Console Admin API key is found and deleted at `platform.claude.com/keys/admin-keys` in the Claude Console, and it has no selectable scopes.

**If you have an error log, read the 403.** A request beyond the key's scopes fails with a `permission_error` whose message follows this pattern:

```
Missing required scopes. Got: [<scopes the key carries>] Needed one of: [<scopes the endpoint accepts>]
```

On delete endpoints the second part reads `Needed: [...]`. A message containing `Got: ['read:compliance_activities']` identifies a key with the Activity Feed scope alone.

Take care before deleting a key you cannot place. Deletion applies from the very next request without a grace period. An unused Compliance Access Key will not lapse by itself either, because these keys have no automatic expiry.